**Citations with PDFs in Claude on Amazon Bedrock**

Citations is a feature that allows Claude to reference specific parts of a document in its responses. On Amazon Bedrock, it can be combined with Claude's PDF processing, so that an answer about a PDF points to the relevant parts of that PDF. The combination is particularly useful for research, document analysis, and content extraction workflows.